# Troubleshooting Briefing: Hands, Text and Faces in Nano Banana 2 Output

The QuickDesign skill, part of the `quickdesign` plugin in anthropics/claude-plugins-community, documents failure modes of the image-edit model Nano Banana 2 along with their mitigations. Three of them concern hands, text and faces.

**Symptom: broken hands or wrists.** The skill reports hallucinations when the subject holds a partially occluded prop. Results include severed wrists, six-finger grips, floating hands and props that phase through fingers. Three prompt changes are advised. A two-hand pose can replace a single-hand grip that keeps failing, since the skill says Nano Banana 2 handles two-hand grips far more reliably. Explicit contact verbs help, such as "palm wrapped around the heel, fingers gripping the toe". An anatomy guard clause can be added: "exactly five fingers per hand, no extra digits, anatomically correct hands and wrists".

For these hand faults, the skill instructs Claude to regenerate silently 1–2 times before paging the user. Its argument is that a regeneration of about 12 credits is cheap and the user's attention is not.

**Symptom: missing or garbled text.** Engraved "925" marks on jewelry, brand wordmarks, care labels, model numbers and billboard text in a scene are all at risk. According to the skill, Nano Banana 2 routinely omits engravings, turns printed labels into illegible squiggles and swaps logos for glyphs that are similar but wrong. The remedy is to state the exact text in the prompt; "preserve branding" is too vague. The skill says a validator service checks for dropped fine print, and a candidate that loses it should be retried with a sharper prompt.

**Symptom: the face changes.** Full-body wide shots can drift on facial details, because Nano Banana 2 is strongest at tight selfie crops. When identity fidelity is critical, the skill prefers half-body or selfie compositions.